**Small company, no Anthropic account team. Who tells us whether we can offer ZDR to our customers?**

Check Anthropic's Verification Portal first. Terms for offering zero data retention (ZDR) on Claude to your customers ("end customers") appear under **Platform Zero Data Retention terms** at https://portal.anthropic.com/programs/platform-terms. Look there for terms that cover your end customers' traffic.

Should the portal show nothing, a company would normally go to its Anthropic account team. Since you have none, contact the Anthropic sales team at https://claude.com/contact-sales. Ask them three things:

- Can our company offer ZDR?
- Which terms apply to us?
- How do we accept them?